**Troubleshooting: "Did SEP-2596 break my MCP implementation?"**

*Situation.* Your Model Context Protocol implementation uses the HTTP+SSE transport, or sets `includeContext` to `"thisServer"` or `"allServers"` in `sampling/createMessage`. You have learned that SEP-2596, the feature lifecycle and deprecation policy created 2026-04-17, gave these features an earliest removal.

*Diagnosis.* SEP-2596 introduces a process and leaves protocol behavior as it was. Both features were already informally deprecated, and the SEP classified them as Deprecated and made their timeline explicit. Neither had a stated removal date beforehand, so no commitment to implementers was shortened.

*What the timeline says.*

- For HTTP+SSE, the earliest removal was set at three months after the SEP reached Final, and the migration target is Streamable HTTP.
- The two `includeContext` values follow the schedule of the Sampling feature, which SEP-2577 deprecates, and are removed no later than Sampling itself. To migrate, omit the field or use `"none"`.

*Common misreading.* An earliest removal is not an expiry. Core Maintainers make a deliberate removal decision while preparing a release, much as SEP-1730 makes SDK tier advancement a maintainer decision rather than the result of a timer. A feature may therefore stay Deprecated past its earliest date.

*If you are looking for code.* SEP-2596 has no reference implementation, because it defines a process. The edits applying the policy to these two features were specification edits, set to land directly in `draft/` when the SEP reached Final.

*Confirming present status.* A Final SEP is kept as a record of the accepted design and is not updated when the protocol changes. Check the current MCP specification and its changelog to see whether either feature has since been removed.